By default, a preview server in Claude Desktop's Code tab runs with the project root as its working directory. When the server must start somewhere else, such as a `frontend` subfolder, give a path relative to the project root in its `.claude/launch.json` entry:

```json
{ "name": "web", "runtimeExecutable": "npm", "runtimeArgs": ["run", "dev"], "cwd": "frontend" }
```

The field that takes this path is `cwd`, and `${workspaceFolder}` stands for the project root when you want to name it outright.